A school-timetable vendor runs many services on AWS, but only its login service should be able to speak for the app when teachers log in with Claude accounts. Signing in with Claude (beta) controls this in the signed-JWT settings of a confidential client.

On the app's **Client authentication** tab in the Claude Console, the developer selects the **Identity provider**, the issuer that signs the back end's tokens. A missing one is added with **Register a new issuer** and then **Register**. Next comes a **Subject pattern** that the tokens match in their `sub` claim, or claim conditions under **Advanced match options**.

`auth.claude.com` accepts any token from that provider that matches. A loose pattern could admit tokens issued to the vendor's other services, so the conditions should be as narrow as the back end allows.